RAINN, the Rape, Abuse & Incest National Network, uses Claude for work well outside its engineering group. Its communications team relies on Claude connectors to fast-track everything from presentations to creative briefs. In a Q&A with Anthropic, CTO William Bondurant said that having Claude help with administrative tasks frees resources for core services, and he offered his own calendar as an example: "I don't schedule my own meetings anymore. Cowork does it."